When does research for a client meeting get requested? If the advisor named the topic, the request travels in the same message as the parallel data pull, except that an open book-of-record question (which of two overlapping systems to read) delays it until the overlapping reads are sent. If the topic surfaced from the pull itself, the request follows the pull's return. In the `/pre-meeting` skill of Anthropic's Claude for Financial Advisors plugin, this read of the research platform, numbered source 9, is a `research-read` dispatch and not a `source-extract` one.